**I'd love a single request that dumps every version of all our Claude skills. Can I leave the skill ID out of the versions URL?**

You can't, because each version operation in the Claude Platform Skills API is reached through its parent skill. All four have paths starting with `/v1/skills/{id}/versions`:

```
POST   /v1/skills/{id}/versions
GET    /v1/skills/{id}/versions
GET    /v1/skills/{id}/versions/{version}
DELETE /v1/skills/{id}/versions/{version}
```

In order, these are Create Version, List Versions, Get Version and Delete Version. To assemble the inventory you describe, call `GET /v1/skills` to list the skills, then call List Versions for each skill, substituting its ID for `{id}`.